**One edited tool list, no cache left**

A developer drops a tool from `tools` on turn thirty of a Claude API conversation and finds the whole prompt cache invalidated. The cause is position: tool definitions form the very front of the prompt prefix, which is why `tools` is normally left untouched for as long as the conversation lasts. To add or remove tools between turns without losing the cached prefix, the developer can use the beta called mid-conversation tool changes. It requires a beta header and works on supported models, which exclude Claude Sonnet 5.